**"Per-message effort" and "preserved thinking" both show up for Claude Fable 5.1. Are those two names for one feature?**

They are separate, and each answers a different question about a multi-turn conversation.

Per-message effort concerns the effort level, the setting that steers how deeply Claude Fable 5.1 thinks. It lets you change that level partway through a conversation without invalidating the prompt cache. A coding assistant could use one level for a rename and another for a tricky bug while its cached content stays valid.

Preserved thinking concerns the thinking blocks that Claude Fable 5.1 has already produced. It governs when those blocks stay usable, both across a switch of models and across changes to the conversation. Check its rules before you switch models mid-conversation or alter earlier turns.